**Q: I know Slack works with Anthropic in some way. What did Slack actually get out of it, and is there a number attached?**

Slack is a Claude Platform customer, meaning it builds with the Claude API. On Anthropic's Claude enterprise solutions page, the company said: "Slack’s close collaboration with Anthropic has helped our Engineering and Product teams accelerate prototyping and model testing." The number concerns users rather than those internal teams. Anthropic's page reported that the average user saved 97 minutes per week through summarization and recap features. The page lists Slack as a large software company in North America.